Seven categories are on offer when a user logs an event against a litigation matter, and a freeform type is accepted where none of them fits. The list runs Procedural, Discovery, Substantive, Strategy, Risk re-assessment, Stakeholder and Administrative. Claude presents these event types as the first step of an update under `matter-update`, a skill of the litigation-legal plugin in the anthropics/claude-for-legal repository.